A rebuilt mobile app and a new desktop platform aimed at active traders were the first places where one trading and investing company relied largely on Claude in 2026. Its internal agents and its brand came next, handled with the same working method. The company was etoro, and Anthropic's case study on it is titled "etoro rebuilds its apps, agents, and brand with Claude."